**The reviewer in Claude Code says my function doesn't trim whitespace, but I'm looking at the trim() call right now. How do I push back without just ignoring it?**

Quote the finding back to Claude and ask it to check again. `/code-review` reads your change in a clean context, without the session's history, and a reviewer reading code cold can miss things. A finding that seems off or that you can't verify is one to question.

State what was reported, point to what contradicts it, and ask for a verdict. For an email validator named `isValidEmail`, you could type:

```
You reported that isValidEmail doesn't trim spaces, but line 4 calls trim(). Check again and tell me whether the finding stands.
```